**platform.claude.com in Claude Code**

platform.claude.com became the domain for the OAuth and API Console URLs in Claude Code 2.1.7, released January 14, 2026. It replaced console.anthropic.com, which those URLs had used until then. The change covered both kinds of address: the OAuth URLs and the API Console URLs.